Closing week at a regional trucking firm leaves Dmitri with one nagging question: where should he look to find costs the company has incurred but nobody has billed yet? These costs are booked as accounts payable accruals, which cover goods or services received but not yet invoiced at period end. The journal-entry-prep skill in Anthropic's Finance & Accounting plugin names four places to draw the numbers from. The first is open purchase orders with confirmed receipts. The second is contracts under which services have been rendered but remain unbilled. Third come recurring vendor arrangements, such as utilities, subscriptions and professional services. The last is employee expense reports that were submitted but have not yet been processed. Working through that list, Dmitri would check the tire order that arrived on the 29th, the depot's power bill and the drivers' pending expense claims.